**Code exchange: the last stage of linking a customer**

The code exchange closes the Linked billing flow in the Claude Platform OAuth beta. That flow has three participants: the customer's browser, your back end and `auth.claude.com`. After the customer approves, `auth.claude.com` redirects the browser with a code, and the browser delivers it to your back end. Your back end checks `state` and `iss`, then sends the code to `auth.claude.com`. The reply holds the connection ID and OAuth tokens, which your back end stores.